A student building a lecture-transcription project has her app's ID and secret saved, yet the message she must sign calls for two more values. She can't find them in her app settings and asks where they come from.

Both come from the webhook that Zoom sends to her server. In Zoom RTMS, the handshake signature covers the message `${clientId},${idValue},${streamId}`. The RTMS connection architecture guide in the partner-built Zoom plugin (anthropics/knowledge-work-plugins) says `streamId` is taken from the webhook payload field `rtms_stream_id`. The middle value comes from the same payload: `meeting_uuid` for meetings and webinars, `session_id` for Video SDK sessions. Her handler should read these fields from the payload, for example with `payload.meeting_uuid || payload.session_id`, then sign the message with HMAC-SHA256 using the client secret. The payload also supplies `server_urls`, the address for the signaling WebSocket.